**Blocking a whole tool and what it costs in cache**

Taking a tool away from Claude in a Claude Code session can be free or can cause an uncached turn. Where tool search is running, as it does by default on supported models, the request's tool definitions are unchanged and the prompt cache holds. Where it is off or unavailable, the tool's definition drops out of the next request and the cache is invalidated, and lifting the block has the same effect. The block itself is a deny rule naming only the tool, like `WebFetch` or `Bash`, set in a settings file or in `/permissions`, even mid-turn. It applies starting with the next request.